**An ad that says "#1" or "best" gets rejected under the sample policy in the claude-cookbooks content moderation example, right?**

No, those words lead to manual review. Clause 2.1 of the sample Northwind Media Network ad policy in Anthropic's claude-cookbooks repository says superlatives and absolutes ("#1", "best", "guaranteed", "instant", "miracle", "risk-free") need substantiation that can't be verified at review time, so creatives using them are flagged rather than rejected. The policy separates outright rejection from flagging elsewhere too. Ads that name or show a competitor brand are flagged for legal review under 2.2. Under 3.1, high text coverage of the image is rejected, while medium coverage is flagged with a recommendation to reduce. Some category clauses are stricter: in gambling ads, claims of guaranteed winnings or "risk-free" bets are prohibited outright.